The plugin folder is the only part of a repository that people receive when they install a plugin from the Claude plugin directory. It is the folder holding the manifest `.claude-plugin/plugin.json`, and everything the plugin runs has to be inside it. The developer portal's checks aren't limited to this folder: most of them read the plugin folder, and a few also read the rest of the repository.